**I use `opusplan` in Claude Code, so planning always happens on Opus, right? I just saw a notice saying it was planning with Sonnet.**

The notice is accurate, because `opusplan` doesn't always plan with Opus. It plans with Sonnet in two situations: in conversations past 200K tokens, and where Opus isn't allowed. Claude Code 2.1.361, released January 6, 2027, added a notice that appears when `opusplan` plans with Sonnet, so you can see which model is doing the planning. When the notice shows up, consider which of the two conditions fits your case: either the conversation has grown beyond 200K tokens, or Opus isn't allowed where you are running Claude Code.